A warehouse app's assistant triggers stock recounts through the developer's own function. Whenever the scanner service is down, that function throws in its background thread, and the conversation seems to hang with no ending.

The cause lies in how Claude Managed Agents (beta) treats custom tools, which the client runs itself: a call stays open until it has a result. A crashed function sends none. The client should catch the exception and still send a `user.custom_tool_result`, with `is_error` set to `True` and text that describes the failure. In the Python SDK, where `run_recount` is the developer's function and `call_id` is the `id` of the `agent.custom_tool_use` event:

```python
try:
    text, is_error = run_recount(tool_input), False
except Exception as error:
    text, is_error = f"Recount failed: {error}", True
client.beta.sessions.events.send(
    session_id,
    events=[
        {
            "type": "user.custom_tool_result",
            "custom_tool_use_id": call_id,
            "content": [{"type": "text", "text": text}],
            "is_error": is_error,
        },
    ],
)
```

Success and failure share one send, so both close the call.